**Server-side fallback: cases with no retry**

Server-side fallback, a beta feature of the Claude API, retries a refused request on another model. Six situations stop it from doing so:

- The fallback model is rate limited or overloaded.
- A workspace rate limit of 0 blocks the fallback model.
- The refusal's category is excluded.
- Default routing has no model for the category.
- A tool-use block is open in a stream.
- A compaction summary was declined.

In each one, the caller receives the previous model's refusal, and later entries in `fallbacks` don't run. Requests with a schema, meaning structured outputs or strict tool use, have additional cases.